Inside an `execute` override, a driver for the beta browser toolset in Anthropic's Python and TypeScript SDKs has three ways to affect a call from Claude. It can alter the input ahead of the parent's `execute`, and the SDK won't re-check what was altered. It can alter the result once the parent's `execute` has returned. It can also refuse the call with `ToolError`, which Python code raises and TypeScript code throws.